**Q: When the On-Call Kit's weekly handoff finds a broken tool binding or an outdated playbook, what form does the finding take? And what if nothing has changed?**

Findings come from the Drift check, the part of the `handoff` skill in Anthropic's On-Call Kit that looks for changes underneath the playbooks. Under the kit's rule 9, each flag arrives as a proposal, never an edit. The skill gives three forms: "re-run Discover for this binding," a PR amending a reference file, or "re-run the replay against post-change incidents", for which it points to the re-validation triggers in `eval/replay.md`.

A quiet week with no drift gets a single line: "no drift detected."